The owner of a three-person advisory firm doubts that a general AI workspace would fit his niche. He asks what real customers ended up doing with one, beyond what its makers intended.

Anthropic's customer story about Genspark lists use cases that users invented and nobody at Genspark had planned for. A New York real estate analyst was producing investor pitch decks in hours, work that used to take weeks of multi-person research, and had started winning contracts away from larger firms. Japanese seafood industry CEOs used Genspark to analyze domestic demand and source new leads. One customer used Genspark's agent to resign from a job he found too uncomfortable to quit in person.

The analyst's case is the closest to the owner's, since it involves competing with bigger firms. All three are individual examples as the story reports them.